Gardeners type one-line questions into a planting-advice app, so its developer measures only the question and assumes requests are tiny. The function definition that lets Claude check local conditions is left out of the sum.

Token counting on the Claude API takes client tools as input. In the Python SDK, the `tools` list goes to `client.messages.count_tokens`, each entry with `name`, `description` and `input_schema`:

```python
response = client.messages.count_tokens(
    model="claude-opus-5-6",
    tools=[
        {
            "name": "get_weather",
            "description": "Get the current weather in a given location",
            "input_schema": {
                "type": "object",
                "properties": {
                    "location": {
                        "type": "string",
                        "description": "The city and state, e.g. San Francisco, CA",
                    }
                },
                "required": ["location"],
            },
        }
    ],
    messages=[{"role": "user", "content": "What's the weather like in San Francisco?"}],
)
print(response.json())
```

On `claude-opus-5-6`, this request with one tool and a short question returns `{ "input_tokens": 403 }`. Server tools other than the advisor tool cause an error at this endpoint.